**I want Claude to return a list of `Book` objects in Java. I've got `List<Book> books` as a local variable. Can the SDK build the structured outputs schema from that?**

No, a valid JSON schema can't be derived from that local variable. The cause is Java's generic type erasure: generic type information is retained for fields in a class's metadata, but it is erased in other scopes. Put the list in a field of a class, and the Claude Java SDK can derive the schema:

```java
static class BookList {
    public List<Book> books;
}
```

Here `BookList.books` has the very same type, `List<Book>`, yet it works because it is a field. Pass `BookList.class` to `outputConfig`, and keep both `BookList` and `Book` as top-level or `static` nested classes.